An internal terminal tool answers questions for network operations staff. Its developer wants text to appear live, followed by one last line saying which model finished the reply and why it stopped. Her Claude API requests use server-side fallback, the beta (header `server-side-fallback-2026-07-01`) that retries a refused request on another model within the same call.

One Python SDK loop over four event types does it. Here `stream` is the result of `client.beta.messages.create` with `fallbacks="default"` and `stream=True`:

```python
model = None
for event in stream:
    match event.type:
        case "message_start":
            model = event.message.model
        case "content_block_start":
            block = event.content_block
            if block.type == "fallback":
                model = block.to.model
        case "content_block_delta":
            delta = event.delta
            if delta.type == "text_delta":
                print(delta.text, end="", flush=True)
        case "message_delta":
            print(f"\n{model} {event.delta.stop_reason}")
```

The first two cases track the model, starting from `message_start` and changing when a `fallback` block marks a handover. The third prints text fragments, and `message_delta` supplies the stop reason for the closing line.